A veterinary clinic network runs its appointment assistant from several regional deployments, each pinned to an SDK release that nobody has touched in a year. The developer wants Claude Sonnet 5.6 and plans to change one string in production.

Changing the model ID is the right first step for Messages API code, and the new ID is `claude-sonnet-5-6`. Along with that edit, the developer checks that the platform, the deployment, the region, the SDK and any gateway in the request path support the model. The changed code then runs in a development environment before production traffic switches over.

Both steps apply to every starting model: Claude Sonnet 5.5, 5, 4.6, 4.5 and 4, and Claude Haiku 5.5 and 4.5. An agent built on Claude Managed Agents follows separate steps for moving to a new model.